A team lead at a design agency keeps an inventory of everything her colleagues add to Claude. A coworker asked for a web data plugin, and she wanted the exact name of every tool it contains before she filled in the record.

The plugin was Firecrawl, described in the Claude marketplace as "Search and extract web data." Its listing answers her question with 13 tool names, all beginning with `firecrawl_`:

- `firecrawl_developer_search`
- `firecrawl_research_inspect_paper`
- `firecrawl_research_read_paper`
- `firecrawl_research_related_papers`
- `firecrawl_research_search_papers`
- `firecrawl_search`
- `firecrawl_find_tools`
- `firecrawl_scrape`
- `firecrawl_search_feedback`
- `firecrawl_gov_search`
- `firecrawl_agent`
- `firecrawl_agent_status`
- `firecrawl_agent_activity`

She copied all 13 names into her inventory under the entry for the Firecrawl plugin.